**Picking a repository makes this a Claude Code task** is a message that can appear in the **Repository** row of the **New scheduled task** dialog. When it does, select a repository so that the task runs Claude Code in a cloud session. If you skip the repository in that situation and add only a schedule trigger, the result is a scheduled task for claude.ai chat. Claude Code cloud scheduled tasks, formerly routines, are in research preview.